**Shell session: recomputing a transparency log key's fingerprint**

A few command-line tools are enough to see how the fields of an Access Transparency transparency log key relate. The log is in beta and is served by the Compliance API. This session uses an organization-level Compliance Access Key.

```bash
curl --fail-with-body -sS \
  "https://api.anthropic.com/v1/compliance/transparency_log/keys" \
  -H "x-api-key: $ANTHROPIC_COMPLIANCE_ACCESS_KEY" \
  -H "anthropic-version: 2026-10-21" > keys.json

jq -r '.log_keys[0].public_key' keys.json | base64 -d | sha256sum
jq -r '.log_keys[0].fingerprint, .log_keys[0].key_hash' keys.json
jq -r '.log_keys[0].verifier_key' keys.json | cut -d+ -f3- | base64 -d | head -c 1 | xxd -p
```

The download uses the same `x-api-key` and `anthropic-version` headers as `GET /checkpoint`. That endpoint replies with a `text/plain` signed note, while this one replies with JSON holding `type` (always `transparency_log_keys`), `origin` and `log_keys`.

Index 0 is safe because `log_keys` is never empty. ECDSA keys precede other algorithms, and each algorithm's group opens with the key that signs new checkpoints, followed by the others, newest first.

The first `jq` pipeline hashes `public_key`, which is a base64 DER `SubjectPublicKeyInfo`. Its 64 hex digits should equal `fingerprint`. The `key_hash` repeats only the first 4 bytes: the fingerprint `1dff5fe420d49743fe444a04fc17f818eea856699dec2ebbc24df15602c74a58` gives `1dff5fe4`. Those eight digits select a key and do not identify it. No origin went into the hash, which differs from the name-dependent Ed25519 key ID in the base signed-note format.

The last pipeline takes the third part of `verifier_key`, whose layout is `<origin>+<key_hash>+<base64 key>`, and prints `02`, the type identifier for `ecdsa_p256_sha256`. The DER key follows that byte. An `ml_dsa_65` key begins instead with `0xff` and the text `axt.anthropic.com/ml-dsa-65`.